# `GET /v1/organizations/analytics/plugins`

`GET /v1/organizations/analytics/plugins` is an Analytics API endpoint on the Enterprise plan. It returns install and invocation counts per plugin and per day, covering both Claude Code and Cowork, and the results can be grouped by user, RBAC (role-based access control) group, or product. The data comes from Anthropic's records, so no exporter is needed. Activity that arrives at Anthropic without a plugin name is combined into a single `third-party` row.

```text
GET /v1/organizations/analytics/plugins
```